According to the eval report, a podcast show-notes generator cost `$0.000` on every case. The developer knows those Claude API calls were paid, so the figure can't be right.

In the full report viewer of the claude-api skill's `/claude-api build-eval` workflow, each perf column, meaning a column of performance figures, should carry a non-trivial value. A column full of `$0.000` or `0` means that the runner, the script that runs the app against each input, didn't emit that field. The zeros signal absent data rather than a measurement.

He updates the runner to write the missing field and rebuilds `report.html` with `build-report.mjs`. Scanning every perf column for such runs of zeros belongs to the verification done before the report is handed to anyone.